**Q: I keep several git worktrees of one repo open and use Claude Code in each. Do they share settings and memory? Also, can I keep my claude.ai MCP servers out of Claude Code?**

Both points were addressed in Claude Code 2.1.63. Git worktrees are separate working directories of one repository, and that release made project configs and auto memory (the useful context Claude saves automatically) shared across worktrees of the same repository.

For the second question, 2.1.63 added an environment variable that opts out of making claude.ai MCP (Model Context Protocol) servers available. Set it to `false`:

```bash
ENABLE_CLAUDEAI_MCP_SERVERS=false
```